**Q: Before handing a folder to `ant apply`, I'd like to audit it by hand. What should I search for?**

When Anthropic's `ant apply` walks a directory for Claude Managed Agents resources, four things get picked up, at any depth:

1. A file with a top-level `type:` key.
2. A file sitting directly in `agents/`, `environments/`, `memory_stores/`, `vaults/` or `deployments/`.
3. A file whose name is, or starts with, `agent`, `environment`, `memory_store` or `deployment`, such as `agent.md` or `environment_staging.yaml`.
4. A directory that contains a `SKILL.md`, which is how a skill is laid out.

For a file, meeting any one of the first three conditions is enough. Check your audit against `ant apply --dry-run -v <directory>`, which prints the plan with every field and changes nothing.